**I thought Claude Code always stops to ask about sandbox network access, even in auto mode. I also remember `allowMachLookup` having no effect on my Mac. Did either change?**

Both changed in Claude Code 2.1.97, released April 8, 2026. From that version, auto mode and bypass-permissions mode auto-approved sandbox network access prompts, so in those two modes the prompts stopped waiting for you. The same release improved the sandbox so that the setting, whose full name is `sandbox.network.allowMachLookup`, took effect on macOS. If you still see the old behavior, check your installation with `claude --version`.